**Our API gateway compresses responses, sets a session cookie and sometimes redirects to another path. Will any of that bother Inference hooks? We'd also like to include our scan details in the reply.**

Two of those need fixing on the route that serves your AI security server, the endpoint Anthropic calls for verdicts in Inference hooks (available only to Claude Enterprise organizations). The verdict body must be uncompressed, so turn compression off. Redirects are not followed, so the configured URL has to answer directly. Cookies are simply ignored.

Your scan details can ride along. Unknown fields in the verdict body are ignored, so you can return a richer object next to `action`, `deny_reason` and `reference_id`. Watch the size, because Anthropic reads at most 64 KiB of the response body, and an oversized body is a webhook failure.